An operation that has side effects, runs a complex workflow, or needs validation and business logic belongs in an MCP tool. Plain access to relatively static or template-based data, identified by simple parameters in a URI such as `file://documents/{name}`, belongs in an MCP resource. This division is the recommendation of the Node/TypeScript MCP server guide in Anthropic's mcp-builder skill, a guide written for projects that already depend on v1 of `@modelcontextprotocol/sdk`.